Standing in an airport security line, an event planner remembers that she needs a vendor comparison ready before she lands. Her laptop is shut in her bag and will stay that way.

She can start the job in Claude Cowork from her phone. Claude keeps working in the cloud even when the laptop is closed, and she can check in, redirect it, or review the result from anywhere. Because the work runs in the cloud, her computer does not need to be open for it to progress.

Whether this is already switched on depends on her plan. It is available automatically on Pro, Max, Ultra, and Team plans. On an Enterprise plan, the organization can opt in.